Three former classmates compare notes: one works in a corporate legal department, one is an associate at a firm, and one runs her own practice. Each asks whether the same setup questions could fit all of them. The `cold-start-interview` skill in the litigation-legal plugin (anthropics/claude-for-legal) does not ask everyone the same things. It opens with Part 0, which covers role, side and an integration check. The role is in-house, firm associate or solo. The side is plaintiff, defense, both, or varies by matter. After Part 0, Claude walks only the sections that match the selected role. The interview branches because the vocabulary is different for each of the three roles, so each classmate would see a different set of sections after running `/cold-start-interview`.